**Q: My coworker keeps saying we should "batch" our product-description job on Claude Platform. Is that one giant prompt that returns one giant answer?**

It isn't. Batch processing on Claude Platform, known as Message Batches, takes a collection of separate Messages API requests and runs them asynchronously. You submit them together and read the output after the batch has ended. Every request produces its own result, so 300 product-description requests yield 300 results. Each request carries a `custom_id` that you choose, and that ID appears on the matching result, which is how you tell which description belongs to which product. In the Python SDK, `client.messages.batches.create(requests=...)` submits the batch, and `client.messages.batches.results(batch_id)` lets you iterate over the per-request results.